The math reference of the `k12-lesson-differentiation` skill (repository anthropics/k12-teacher-skills) describes its formative-assessment follow-up question as "the highest-stakes follow-up of any subject." Its reasoning is that in math, formative-assessment data can change which scaffold type is appropriate, conceptual or procedural, and not just refine an approach already chosen. The file adds that even informal teacher observation, such as "they froze when I showed them the area model," is useful signal for targeting the prerequisite warm-up.